**A high-priority Windows source that supplies no Claude Code policy**

A lower-priority source can remain the one that provides Claude Code's managed policy even though a Windows source ranked above it exists. This happens when the higher Windows source has a single entry, the switch that decides whether WSL follows the Windows policy chain, set to either `true` or `false`. Claude Code doesn't treat such a source as a policy source. The single key in question is `wslInheritsWindowsSettings`:

```json
{"wslInheritsWindowsSettings": false}
```